**Error codes of Delete Skill**

`claude_code_key_creator_not_member` and `organization_on_hold` are the two error codes listed for the Claude API's beta Delete Skill endpoint, `DELETE /v1/skills/{skill_id}`. Both come with HTTP status 400. They are not the only possible failures: Delete Skill, like any method of the API, can also return the general HTTP errors.